**I saved an API key to a vault and got no error back, so the key is good, right? I'd also expect a bad one to kill the session right away.**

Neither assumption holds. Claude Managed Agents (beta) stores vault credentials as you provide them and doesn't validate them until session runtime. A successful create call tells you that the credential was stored, and nothing about whether the third-party service will accept it.

When a credential is invalid, the problem surfaces during the session as an authentication error or a downstream error. That error is emitted, but it does not block the session from continuing. A mistyped or expired key can therefore sit in a vault unnoticed until a session uses it, and that session can keep going afterward. Watch for the emitted errors instead of treating a still-running session as proof that the credential worked.